**Where to report a Claude Code problem when feedback won't send**

Repeated `Couldn't send feedback` errors in Claude Code, whether they cite a timeout, an unreachable service, a server status code, or nothing specific, leave the report unreceived. Another route exists, but anyone can read what is posted there, so strip out source code, session transcripts, and other confidential material first. That route is opening an issue at github.com/anthropics/claude-code/issues.